**"Streaming thinking summaries": summary first, answer second**

"Streaming thinking summaries" names an Anthropic example for Claude Platform that shows a summary of Claude's thinking as it arrives and then shows the answer. Summary text requires `display` to be `"summarized"` in the `thinking` request field, since many models default to `"omitted"`, which returns no text. Timing depends on the model: on Claude Opus 5.6 and Claude Sonnet 5.6, each summary arrives after the reasoning ends, and no request setting changes that.